**Q: I assumed every streamed chunk from the Claude API was plain text I could print, but that broke when I added tools. Are there different kinds of chunk?**

Yes. A delta is an incremental update to a content block, and in the Claude Cookbook RAG guide of July 2, 2024 (written for older Claude 3 models), Claude API streaming had two types:

- **Text deltas** carry text strings in a text update.
- **Input JSON deltas** carry pieces of a tool's input JSON object in a `partial_json` field.

A `partial_json` value is only a fragment of the tool input. Accumulate the fragments from the `content_block_delta` events, then parse the complete JSON once `content_block_stop` arrives. Pydantic or the SDK helpers can do the parsing.